**JS heap or native memory in Claude Code**

A heap snapshot covers the JS heap and misses native memory, so it matters which of the two holds most of a Claude Code process's memory. One report in the conversation answers that. It gives the total, splits it into heap and non-heap portions, and names signs of a leak, for example fast memory growth or unusually many open handles. That report is the summary from `/heapdump`.